**`gave way, cut short` and `gave way, unseen` in the Claude Code debug log**

These endings mark a mod's toast that a newer toast from the same mod replaced in Claude Code's classic renderer. `gave way, cut short` means the older toast was showing, and `gave way, unseen` means it was waiting and never appeared. In this renderer, a `$.ui.toast` message is a single line at the right under the prompt, starting with the mod's name, rather than a box at the top right. Combine the messages into one toast to show both.